To place a concern within the Model Context Protocol (MCP) specification 2026-07-28, match it to one of seven components. Resources, prompts and tools exposed by a server are Server Features, while elicitation provided by a client is a Client Feature. Pagination and argument completion count as Utilities. Authenticating over an HTTP-based transport falls under Authorization. Negotiating a protocol version or an extension, or working with an earlier revision, belongs to Versioning and Compatibility. Request and response, multi round-trip requests (MRTR), and subscribe and notify are Message Patterns. The core JSON-RPC message types form the Base Protocol.